New hires at a fitness-coaching startup keep forgetting the in-house decorator that resends a declined prompt to another Claude model. Each forgotten decorator means an endpoint where athletes get no answer.

Client-side fallback (beta) moves the job off individual functions and onto the SDK client. It is middleware, meaning code that runs around each request, and it's configured a single time when the client is built. That one setting covers every request the client sends, so the decorator can be deleted. In the Claude Python SDK:

```python
from anthropic import Anthropic, BetaRefusalFallbackMiddleware

client = Anthropic(
    middleware=[BetaRefusalFallbackMiddleware([{"model": "claude-opus-4-8"}])],
)
```

The endpoints should call `client.beta.messages.create(...)`, because the middleware handles the beta Messages methods. A request that sets `fallbacks` raises an error, so such requests need a separate client with no middleware.